**Letting one stream wait longer without touching other Python requests**

A developer wants a Claude API stream to tolerate long silences while ordinary, non-streaming calls keep their current limit. Changing the client's setting would affect those non-streaming calls too, so the override belongs on the streaming request. Left alone, a started stream in the Anthropic Python SDK fails after 5 minutes of receiving nothing. This call allows 600 seconds instead:

```python
from anthropic import Anthropic

client = Anthropic()

stream = client.with_options(timeout=600.0).messages.create(
    max_tokens=1024,
    messages=[{"role": "user", "content": "Draft a project plan"}],
    model="claude-opus-5-6",
    stream=True,
)
```

For no limit at all, give `with_options()` the argument `timeout=None`.